The team behind a podcast show-notes generator has just created an app that lets studios cover their own Claude usage. They emailed the link to a dozen studios on the first morning, and none of them could connect an organization.

This is how Linked billing, a beta feature of Claude Platform OAuth, treats a new app. Linked billing lets customers link their organizations so that Anthropic charges them for the requests the app bills to them. Every new app starts in testing, where only the test users the team names can link their organizations.

Opening the app to studios takes more steps. The team proves its domain and publishes the app, and Anthropic reviews it. Organizations that Anthropic invoices for API usage skip that review. Until the app is live, the team can try the flow with people on its test user list.